A colleague's Python snippet says `block_ms=None`, and a Go developer at a greenhouse-automation firm cannot see how to express "no value" for an integer field in the worker for their irrigation-report agent.

The Go SDK has param helpers for this. For a Claude Managed Agents self-hosted worker woken by a webhook, the poller that claims items from the work queue is built with `environments.NewWorkPoller` and configured through `environments.WorkPollerOptions`:

```go
poller := environments.NewWorkPoller(ctx, client, environments.WorkPollerOptions{
	EnvironmentID:      environmentID,
	EnvironmentKey:     environmentKey,
	BlockMs:            param.Null[int64](),
	ReclaimOlderThanMs: param.NewOpt[int64](2000),
	Drain:              true,
	AutoStop:           param.NewOpt(false),
})
```

`param.Null[int64]()` selects non-blocking polling. `param.NewOpt[int64](2000)` sets the reclaim window, which re-claims items leased to a dead worker. `Drain` takes a plain `true` and ends polling once the queue is empty. `AutoStop` is wrapped in `param.NewOpt(false)` and stays off because `HandleItem`, which services each claimed item, force-stops the item itself.